Ferry passengers using an onboard sightseeing-guide agent lose signal often, and the Java backend has to rejoin runs in progress. The draft code fetches the history, and only afterwards starts listening.

Reconnecting to a Claude Managed Agents session goes in a different order: open the stream, list the history, then iterate the stream.

```java
try (var stream = client.beta().sessions().events().streamStreaming(session.id())) {
    for (var past : client.beta().sessions().events().list(session.id()).autoPager()) {
        // record each past event's id
    }
    for (var event : stream) {
        // skip recorded ids, handle the rest
    }
}
```

Opening `streamStreaming` first, in try-with-resources, means the stream is already open and buffering while the history is read. Events that arrive during the listing wait in the stream. Iterating the stream directly needs Java SDK 3.3.0 or later.